**Building a status badge for Git-backed plugin marketplaces. What states does it need?**

Seven, counting the empty one. In the Plugins API for Claude Enterprise, the marketplace field `sync_status` reports how the most recent synchronization went:

- `success`
- `in_progress`
- `failed_content`
- `failed_transient`
- `failed_auth`
- `failed_limits`
- `null`, which means no synchronization has been attempted so far

The four `failed_` values are all failures, so a badge can group them under one color and print the exact value next to it. Give `null` a neutral state, since it signals neither success nor failure. A marketplace whose `source` is `manual` keeps `null` for good, as synchronization is never attempted there. The field covers the latest attempt only.